**Getting an earlier prompt back for editing in Claude Code**

To reword a prompt you already sent in Claude Code, you do not have to retype it. Open the rewind menu with `/rewind` and select that message. Its text reappears in the input field, ready to edit or re-send, if you restore the conversation or choose **Summarize from here**. One summarize action does not refill the field and instead leaves you at the conversation's end with empty input: **Summarize up to here**.